**Questions and answers: rubrics and iteration in the launch-your-agent skill**

The launch-your-agent skill for Claude Code sets up an Outcome for each Claude Managed Agents build. An Outcome combines a task description, a rubric that a grader scores against, and an iteration bound.

*Why is the rubric kept out of the system prompt?*
The system prompt is part of the versioned agent. The skill puts the rubric in the session kickoff instead, so it can be sharpened later for free, with no agent version bump.

*What if the founder has inputs but no correct answers?*
The founder acts as grader. They mark each rubric criterion pass or fail by hand on run #1, and that judgment becomes sharper criteria for run #2.

*What if there is only one good past artifact, or nothing at all?*
A single known-good artifact is used to derive the rubric. With nothing real on hand, Claude and the founder synthesize 2–3 plausible test inputs together, and the first week of real usage is flagged as the eval.

*Can sensitive data serve as test material?*
Only when the founder is comfortable with it, because there is no ZDR (zero data retention). The alternatives are hand-redacting it or synthesizing look-alikes.

*What happens when the agent itself changes?*
After any update (v2, v3…), the skill re-runs the golden set, the real past cases with known-good results, against the new version and diffs the verdicts. The aim is to catch "fixed one case, broke another".

*Does a scheduled agent get special treatment?*
For an agent on a scheduled deployment, the golden-set re-run becomes the pre-flight check before the deployed agent version is changed.